Managing a whole electronic-signature workflow by conversing with Claude requires a link between Claude and the account where signing happens. For SignNow users, that link is the SignNow MCP server, which gives Claude a direct connection to their SignNow account. It is offered on the Claude marketplace as the SignNow plugin, under the description "Automate eSignature workflows directly from Claude".